**Can I register every plugin marketplace in my GitHub org at once with `my-org/*`? I assumed wildcards worked in Claude Code.**

No, a wildcard can't register marketplaces. When you add a marketplace, the `repo` field of a `github` marketplace source has to name exactly one repository. The two ways of adding one fail differently. The `claude plugin marketplace add` command rejects `owner/*` because it isn't a valid `owner/repo` shorthand. In the `extraKnownMarketplaces` setting, Claude Code takes `owner/*` literally, and the clone fails. The wildcard form is valid only in the two policy lists, `strictKnownMarketplaces` (the allowlist) and `blockedMarketplaces` (the blocklist), on Claude Code v2.1.223 or later. To register several marketplaces, add each repository by its own `owner/repo` name.